**Under 1% at full price: what a well-built loop reaches**

Deep in a task, a carefully built Claude agent loop is charged full price for under 1% of its input. Across one full day of real traffic, the best tenth of loops read at least 94% of input from the cache whether or not they were coding agents, and the median was 84%. These directional Anthropic numbers set expectations for prompt caching. A loop that falls below roughly 80% should be inspected for whatever is breaking its cache.